Claude Sonnet coverage for keep-tail compaction, a Messages API beta that puts a summary of older turns ahead of verbatim recent ones, spans four versions. Sonnet 5.5 and Sonnet 5 are listed on every supporting platform. Sonnet 5.6 is absent only from plain Amazon Bedrock. Sonnet 4.6 is absent from plain Amazon Bedrock and from Microsoft Foundry (hosted on Azure). All four appear on the Claude API, Amazon Bedrock (bedrock-runtime), Claude Platform on AWS, Google Cloud (Google managed) and Microsoft Foundry (hosted on Anthropic).